The Everlaw integration in the Claude marketplace, which lets users search and explore an Everlaw database in Claude, lists three tools on its page:

- `GetProjectSearchResult`
- `PostProjectSearch`
- `GetProjectBinders`

They appear by name under the heading "Tools" in the Everlaw entry at https://claude.com/marketplace/plugins/everlaw on claude.com.